A food-truck route planner has one friendly customer willing to try paying for its own Claude usage before launch. The developer's plan is to email the truck owner a link on Monday and watch what happens.

One step has to come before the email. The feature is Linked billing in Claude Platform OAuth, and until an OAuth app is live, only its test users can link it. After setting up the app, the developer adds the test customer's approver as a test user. That approver is the person with the Admin or Billing role in the customer's Claude organization. Next, the developer links and bills that test customer, and after that tests and publishes the app. The customer's organization also has to pay Anthropic directly. Claude Platform OAuth is in beta, so it can change and might not be suitable for production use.